Every publisher served by a comic-lettering tool shares one project on Claude Models on Google Cloud (Google managed). Some don't qualify under Anthropic's criteria, and the developer hopes to relocate them gradually after the terms are signed.

The move belongs earlier. On this platform, zero data retention (ZDR) can cover the whole project, just as it can cover a whole account on Amazon Bedrock or a whole subscription on Microsoft Foundry. It can turn on any time after the Platform Zero Data Retention terms are accepted.

If end customers (client companies) who aren't eligible already use the covered models there, their traffic moves before acceptance, or right away if the terms were already accepted. One exception exists: when Anthropic has given a later date for a specific model, that model's traffic can move by that date instead.